While writing a script that times each command Claude runs in Claude Code, Fatima loops over her script's arguments expecting a program name followed by its flags. She finds only one argument, holding the entire command line.

That is how `CLAUDE_CODE_SHELL_PREFIX` works. The variable wraps the shell commands Claude runs on the user's behalf, such as Bash tool calls, hooks, and the commands that start stdio MCP servers. Claude Code passes each of those commands to the wrapper as one shell-quoted string in `$1`, and the wrapper's job is to re-evaluate that string. Fatima should therefore read `$1` as the whole command and have her script re-evaluate it between its timing steps.

Separate argv tokens, one argument per piece of the command, are the convention of a different variable, `CLAUDE_CODE_PROCESS_WRAPPER`, which wraps Claude Code's own processes.